**A Claude Code mod's settings change never happens on a work account**

If a mod you installed, or loaded with `--plugin-dir`, seems to leave settings untouched while you are on a managed machine or signed in with a Team or Enterprise login, look in the Claude Code debug log. It may show that the mod's `settings.read` hook, its handler for settings reads, was skipped by the built-in guard. The remedy goes through the administrator of your organization: request that they install the mod among the organization's own mods.